How many of a member's Cowork sessions included a successful file edit? Claude Enterprise organizations can answer that through the Claude API's List User Activity endpoint (`GET /v1/organizations/analytics/users`, `read:analytics` scope). A session qualifies once it has one or more successful file-edit tool calls, and the tally of such distinct sessions is `cowork_metrics.sessions_with_file_edits_count`. Two situations yield null: file-edit metrics not enabled for the organization, or an aggregated row whose distinct count cannot be computed. Queries over a date range return an approximation that is typically off by less than 2%.